**Do I need some special serving stack for a Claude support agent, or will an ordinary Python web framework do? And what should the endpoint take in and give back?**

An ordinary framework will do. Flask and FastAPI are both examples of what you can use to wrap your chatbot code into an HTTP service, and this layer is called the API wrapper. It can stay simple.

As for inputs and outputs, the service could accept the user input and return the Assistant response, meaning Claude's reply, in its entirety. A customer's message goes in, and the full answer comes back.

Returning everything at once is one option. The service could also use Server-Sent Events (SSE) to stream responses to the client in real time. Either way, you pair the wrapper with a web interface that customers use to chat with the agent.